An engineer on a logistics company's platform team, Kwame, has been asked how colleagues are using Claude for their longer jobs. His current method is a monthly survey that half the staff ignore, and he would prefer to observe activity with monitoring tooling, as he does for the company's other software.

For Claude Cowork, the answer is OpenTelemetry, an open standard for collecting monitoring data from software. Cowork is the product for collaborating with Claude on shared workspaces and long-running tasks, and its activity can be monitored with OpenTelemetry. Kwame can pursue that route instead of polling people by hand. The Claude Help Center covers the topic in the article "Monitor Claude Cowork activity with OpenTelemetry."